**When pre-approving tools makes a plugin version privileged**

A plugin author can pre-approve `AskUserQuestion`, `TodoWrite`, `ToolSearch`, or any combination of those three without meeting this privileged condition, and leaving the value empty is equally harmless to the classification. Adding any other tool changes the outcome. The frontmatter key involved is `allowed-tools`, and it counts in every Markdown file of the version, not only skills and commands. A version with such a file meets a condition for `reach: privileged` in the Plugins API for Claude Enterprise organizations.